Two colleagues at a publishing house disagree. Lena, on the network team, says she has already let Claude into the catalog service, so the work is done. Ravi, who administers Claude, says he still has a list of hosts to fill in and wonders whether it duplicates hers.

In Claude Tag the two lists sit on opposite sides of the same boundary and decide different things. Lena's is the IP allowlist: her team configures it on the service, and it decides which networks may reach that service. Ravi's is the allowed websites setting: he configures it on the connection in Claude, and it decides which hosts a credential may be sent to. With sessions in an Anthropic-hosted environment, Lena's list holds Anthropic's outbound IP addresses, while Ravi's holds the catalog service's host.